Claude Tag's August 13, 2026 update was illustrated by Anthropic with two engineers in Slack chasing the same bug. Priya has a theory, Devon has the evidence, and neither message asks for anything. The old classifier, which judged each message alone, did nothing twice. Reading the messages together, Claude opens a thread with the investigation already running and pulls both engineers in, with no @-mention. In doing so it acts within the boundaries of the permissions, tools and scope the customer has configured.